**When formatting rules are not enough**

Omar administers an office network that drops connections at irregular times. His usual Claude prompts include rules on length and format, which serve him well for status emails. For this outage, he needs Claude to examine more than one possible cause.

Those rules are quality guidelines, a list of qualities the output should have, and they work well for most prompts. Claude Academy's Claude with Amazon Bedrock course recommends considering process steps, meaning specific steps for Claude to follow, in four situations:

- Troubleshooting hard problems
- Decision making
- Critical thinking
- Any time the aim is to force Claude to consider a "wider" view

Omar's outage is a hard troubleshooting problem. He adds numbered steps telling Claude to list possible causes, compare each with his symptoms, rank them, and then propose a first check.